The help form linked in the Claude Help Center article "Identity verification on Claude" is the way to contact Anthropic about verification. It is meant for a user who has used up their attempts and still cannot verify, in which case Anthropic takes a look. The form also takes questions about identity verification, the user's data, or the verification process.